A customer who has hit a bug should hear that its effect on their work is recognized, and should learn what the team knows and where the issue stands. They should get a workaround when one exists, an expectation of the resolution timeline, and a promise of updates at regular intervals. That is the approach to issues and bugs in `/draft-response`, a skill of the customer-support plugin in Anthropic's knowledge-work-plugins repository.